Kwame is writing a new workflow step that has Claude label incoming issues. He has the step mostly drafted and asks a teammate whether there is a flag that every such step in the project carries.

There is. In the GitHub repository anthropics/claude-agent-sdk-typescript, every workflow step that runs the Claude Code action passes this option in its `claude_args` input:

```
--permission-mode auto
```

The repository's `CLAUDE.md` counts two kinds of step as running the Claude Code action: a step with `uses: anthropics/claude-code-action`, and a step that uses a local action with a `claude_args` input. Both pass the flag. This is the auto permission mode protection, one of three that the repository keeps on jobs that call Claude, alongside the egress-firewall runner and the network allow list.